# Granting access to one key, not the vault: a textbook passage on Claude CMEK

With a customer-managed encryption key (CMEK), data in Claude Platform or Claude Enterprise is protected by a key that lives in your own cloud account. When that key is in Azure Key Vault, Anthropic reaches it through a service principal, the entry for Anthropic's application `anthropic-cmek-client-us` in your Entra tenant.

The grant has three parts. The principal is Anthropic's service principal. The role is **Key Vault Crypto Service Encryption User**, which lets the application read the key's metadata and use the key to wrap and unwrap other keys. The scope is a single key, written as the vault's resource ID followed by `/keys/` and the key name. The vault itself is not the scope.

In the Azure CLI, the resource ID is looked up first and then extended into that scope:

```bash
VAULT_ID=$(az keyvault show --name <your-vault-name> --query id -o tsv)

az role assignment create \
  --role "Key Vault Crypto Service Encryption User" \
  --assignee-object-id <sp-object-id> \
  --assignee-principal-type ServicePrincipal \
  --scope "${VAULT_ID}/keys/<your-key-name>"
```

Two identifiers are easy to confuse here. The client ID, `8635ae1a-3e5d-44e8-a4ed-e0f614466f87`, is the value passed to `az ad sp create --id` when creating the service principal. The `<sp-object-id>` placeholder takes a different value: the `id` field in that command's output.

Once the role is assigned, Claude needs three values from Azure. They go into the **Vault URI**, **Key name** and **Tenant ID** fields of the add-key dialog box. That dialog box also has a **Client ID** field, which stays empty on both Claude Platform and Claude Enterprise.